# Decision guide: where to look for usage of a Claude plugin or connector

A Claude plugin is a package that people add once and then use on claude.ai, in the desktop and mobile apps, in Cowork, and in Claude Code. It can hold skills, commands, agents, an MCP App, or an MCP connector, which points at an MCP server that the builder hosts. Where its usage figures appear depends on how it reached the people who use it.

**Is it listed in Anthropic's directory?** The directory at claude.ai/directory is the catalog inside Claude where people find and add plugins and connectors. Usage numbers for anything listed there, whether a plugin or a connector, are kept in the developer portal.

- If the listing is a connector, open its dashboard in the portal. It reports the health of the server, breaks usage down by product and by tool, and gives a breakdown of errors.

**Did you hand it out yourself, or share it only within your organization?** Then the figures are in one of two places: Claude Code, or the plugin's own page in claude.ai.

- If colleagues in your organization use the plugin or skill on claude.ai, go to the plugin's page there, which displays adoption and activity figures.

| How people got it | Where to read usage |
|---|---|
| Directory listing (plugin or connector) | Developer portal |
| Self-distributed or internal to an organization | Claude Code, or the plugin's page in claude.ai |